**Tracing a model upgrade through a chain of agents**

Picture a research agent listed by a lead agent, with a scheduled deployment running the lead agent, all in Claude Managed Agents (beta). Updating the research agent's model creates a new version, yet the lead agent still references the old one. Updating the lead agent's list fixes that and produces another new version, which the deployment doesn't pick up until it's moved. Session creation code that pins a version needs the same attention. The three things that hold an old agent version are version pins, scheduled deployments, and agents that list the updated agent.